During a late debugging session, Lucía guesses at a model name in Claude Code and types `/model claude-opus-9`. The reply is short:

```text
Model 'claude-opus-9' not found
```

She wonders whether her local install has simply never heard of the model, or whether something remote said no.

The error means she switched to a model by name and Claude Code couldn't confirm that a model with that name exists. When a name is neither a model alias (a short name such as `sonnet`) nor another spelling Claude Code accepts locally, Claude Code verifies it by sending a minimal API request. The "not found" message is usually the API endpoint's answer to that request.

To continue, Lucía runs `/model` with no argument and chooses from the models available to her account.